`ANTHROPIC_FOUNDRY_API_KEY` holds your API key for Claude in Microsoft Foundry, and the Foundry client in Anthropic's SDKs picks it up automatically when the variable is defined. A key is not sufficient by itself for API key authentication. The client also needs either a resource name, such as `example-resource`, or a base URL, such as `https://example-resource.services.ai.azure.com/anthropic/`. One way to set both in a shell:

```bash
export ANTHROPIC_FOUNDRY_API_KEY="your-key"
export ANTHROPIC_FOUNDRY_RESOURCE="example-resource"
```